To update a progress label after every chunk of results, a grant-writing service needs to know where each page of its Claude message batches ends. That makes manual pagination in the Anthropic C# SDK the right fit, since it hands over one page at a time. With `client` as an `AnthropicClient`, the loop looks like this:

```csharp
var page = await client.Messages.Batches.List();
while (true)
{
    foreach (var item in page.Items)
    {
        Console.WriteLine(item);
    }
    if (!page.HasNext())
    {
        break;
    }
    page = await page.Next();
}
```

`Items` is a property holding the current page's entries, read with an ordinary `foreach`. The two methods differ in how they are called: `HasNext()` takes no `await`, whereas `Next()` is awaited to request the following page, and its result replaces `page`. The progress update belongs right after the inner `foreach`.